Jasmine teaches spin classes in Denver and carries her phone everywhere but wears nothing on her wrist. Claude for Android charts some of her fitness data without trouble, while other measurements she asks about stay empty, even though she approved every category on the permissions screen.

Claude for Android reads health data through Health Connect, Android's centralized platform that aggregates information from fitness apps and wearables. Permission alone doesn't produce the data: some data types require a compatible wearable device, such as a Fitbit or a Samsung Galaxy Watch. When health results seem incomplete, Jasmine should consider whether the missing type depends on such a device, and check that her fitness apps are connected to Health Connect. Claude's health feature is in beta on Pro, Max, and Ultra plans, is limited to users in the US, and requires Android 14 or later.